A workspace set to retain data, in the customer's own bucket or in Anthropic-managed storage, may hold copies of API requests and responses once its organization joins a certain Claude Platform beta. Reconfiguring the workspace or the organization at a later date leaves the existing copies where they are. An admin should weigh this before accepting the terms, because it follows from getting access to Enterprise Frontier Safeguards (EFS).